The Valuation Snapshot is described as the centerpiece of the Equity Research Tear Sheet in the S&P Global tear-sheet skill (anthropics/financial-services). It is a table with a Trailing column and a Forward (NTM, next twelve months) column, where EV stands for enterprise value and FCF for free cash flow:

```
| Metric | Trailing | Forward (NTM) |
|---|---|---|
| P/E | | |
| EV/EBITDA | | |
| EV/Revenue | | |
| P/FCF | | |
| Dividend Yield | | |
```